Marco is porting a language-tutoring tool to the Model Context Protocol (MCP). His existing code labels conversation participants as "student" and "bot", and he needs to know which labels the protocol accepts.

MCP 2026-07-28 defines the `Role` type for this. It represents the sender or recipient of messages and data in a conversation, and it has exactly two values:

```ts
type Role = "user" | "assistant";
```

Marco therefore maps "student" to `"user"` and "bot" to `"assistant"` before anything goes over MCP. The same type appears in `Annotations`, the optional hints that a client can use to decide how objects are used or displayed. Their `audience` field is an array of `Role` values describing who the data is intended for, and `["user", "assistant"]` marks content that is useful to both.